Bubble's AI agent is built in LangChain and LangGraph, and that made the move to Claude easy, according to Zachary Tessler, AI Engineering Lead at the no-code platform. He said that "migrating from other models over to the Claude API itself was a minimal amount of work." The bigger investment was Bubble's evaluation suite, which tested each model swap against quality, latency and cost to make sure nothing regressed.